Client-side fallback leaves some streamed refusals for the developer to resolve. The beta Claude SDK middleware normally retries a refused request on listed models, but in a stream it needs a credit token to continue, and some refusals have none. When a stream ends that way with fallback models left, two responses are available. The application can retry the request without streaming, or it can handle the refusal in its own code.